**One engineer, six more, and a November 2026 release**

One engineer working with a coding agent brought a bank's rebuilt internet banking to staff pilot, and six engineers hardened the result before it reached production in November 2026. The single-engineer condition was deliberate, so that the bank could learn what one person and a coding agent could do together. The agent was Claude Code and the bank was Capitec of South Africa, as told in Anthropic's customer story on Capitec.